**Q: The inferred-versus-read flags are only for the analysts' document, correct? I wouldn't expect them in anything the prospect sees.**

They apply more widely than that. In the prospect-intake skill of Anthropic's Claude for Financial Advisors plugin, Inferred vs. Read is the marking that separates figures read directly off a file from figures obtained another way. It applies to every figure in all three outputs: the Prospect Summary, the Analyst Handoff and the What-to-Expect memo. Any number in the two prospect-facing documents that was computed, assumed, or taken from a prior conversation needs the same flag it would carry in the Analyst Handoff.